**Q: Checking an assumption about the anthropics/commerce-agents merchant agent: it can't stage an edit against a listing id that never came back from a tool in the session. Correct?**

Correct. The gates in `merchant_agent/gates.py` let staging accept only listing and campaign ids that tools returned in the current session. A content edit has one further requirement, which is a `get_listing` read. A matching rule covers the later steps: `apply_change` and `discard_change` accept only change ids that were returned by staging or by `get_pending_changes`. A listing id, campaign id or change id with no such origin is not accepted by the corresponding tool.